**Default response length of Claude Opus 5**

By default, the user-facing responses of Claude Opus 5 run longer than those of prior Opus models. The way to control their length is to prompt for it explicitly. The effort parameter is not the tool for this job, because it governs how much the model thinks rather than how much it says. Lowering effort can reduce thinking volume without reliably shortening the visible response.